**Q: Does my authorization server need to download an MCP client's metadata file on every single login? That seems wasteful.**

Caching is the recommended behavior. With Client ID Metadata Documents, where a client's ID is an HTTPS URL pointing to its JSON metadata, the MCP authorization specification (version 2026-07-28) gives authorization servers three SHOULD-level duties. The server SHOULD fetch the metadata document when it encounters a URL-formatted `client_id`. It SHOULD cache that metadata while respecting HTTP cache headers. It also SHOULD follow the security considerations in Section 6 of the IETF Client ID Metadata Document draft and in MCP's own Client ID Metadata Document Security guidance.